`workflow_run.status_idle` and `workflow_run.status_running` track what a budget does to dynamic workflow runs in a multiagent Claude Managed Agents session. Each run that the budget pauses gets `workflow_run.status_idle`, followed by `workflow_run.status_running` once it resumes. Sending `user.interrupt` at the cap with a run open ends no run, as the budget has paused the runs already.